**Can I stash a whole JSON blob of team info in an agent's `metadata` in Claude Managed Agents? And while I'm at it, can two MCP server entries share a name?**

A small blob might fit, but `metadata` is tightly bounded: an agent holds at most 16 key-value pairs, each key up to 64 characters and each value up to 512 characters. Short labels suit it best:

```json
"metadata": { "team": "payments", "stage": "pilot" }
```

Duplicate names aren't allowed. Every entry in `mcp_servers` (the Model Context Protocol servers declared on the agent) needs a unique `name`, and the list stops at 20 servers. The other arrays on the agent definition have higher ceilings: 256 entries in `tools` and 500 in `skills`. These limits apply to the CreateAgent body in the Managed Agents beta (`anthropic-beta: managed-agents-2026-04-01`).